Some analyses need to run on a lab server or cluster instead of a member's own computer. When an organization uses Claude Science, Claude's beta tools for scientific research, in Cowork, the connection to such a machine is made over SSH from the Claude desktop app. The member chooses or adds the machine, clicks **Start new task**, and finishes by sending the message. To reach the point where machines are chosen, open **Science** in the sidebar, look under **Remote compute**, and select **Add compute**.